# Troubleshooting: a Claude-made spreadsheet seems to lack formatting or charts

**Symptom.** After uploading invoice data and asking Claude for a finance spreadsheet, the result shown in the chat looks plain. No filters, styling or small trend charts are visible.

**First check: preview or file?** The preview inside the Claude chat displays only the basic structure of the data. It gives a sense of the content, while the functionality lives in the file itself. Download the spreadsheet and open it before concluding that anything is missing. Formatting, typography, frozen headers, clickable filters on each column and small trend charts become visible only at that point.

**What the opened file normally contains.** When Claude organizes invoice data, it adds features that make the sheet easy to use: column filters, frozen headers (header rows that stay in place during scrolling), trend charts and formatting. A plain preview does not mean these were left out.

**Second check: did the prompt mention `xlsxwriter`?** Certain advanced features depend on Claude using a software package, which works like a specialized tool kit. For spreadsheets, the package to name is the Python package `xlsxwriter`. Mentioning it in the prompt enables:

- sparklines, which are small inline trend charts
- advanced conditional formatting
- sophisticated chart styling

If the downloaded file lacks these, ask for them by name and include the package:

> Add sparklines showing trends over time. You may need to write a Python script using xlsxwriter to get the sparklines and advanced features working.

Then download and open the new file, since the chat preview will again show only the basic data structure.